**Only one of my five custom tools needs fine-grained streaming. Moving from Claude Opus 4.1 to Claude Opus 5.6, can I enable it for just that tool?**

Yes, on Claude Opus 5.6 the setting goes on individual tools. When you migrate from Claude Opus 4.1 or Claude Opus 4.5, take out the `fine-grained-tool-streaming-2025-05-14` beta header and put `eager_input_streaming: true` on each user-defined tool that needs fine-grained streaming. In your case that is the one tool. Apply a change to `tools` like this in new conversations, because a running conversation might require dropping failing blocks. If the request then uses no beta feature at all, send it with the SDK's standard Messages method.